**Model family choices in Claude Tag**

Model family choices, such as "Opus (latest)", were added to Claude Tag in the Claude Code 2.1.284 release of September 28, 2026. A family choice follows the newest model in that family. It could be set in three places: for a thread, as a channel default, or for a user's direct message (DM) with Claude.